An IT administrator at a small architecture firm supports staff on Macs, Linux workstations and Windows laptops. Each of them wants a local weather tool hooked into Claude for Desktop, and on several machines he can't find any settings file to edit.

Claude for Desktop reads its Model Context Protocol (MCP) servers, the programs that supply tools to the app, from `claude_desktop_config.json`. Its location depends on the operating system, and the file must be created if it doesn't exist. With VS Code installed, these commands open it.

macOS (`~/Library/Application Support/Claude/claude_desktop_config.json`):

```bash
code ~/Library/Application\ Support/Claude/claude_desktop_config.json
```

Linux:

```bash
code ~/.config/Claude/claude_desktop_config.json
```

Windows PowerShell:

```powershell
code $env:AppData\Claude\claude_desktop_config.json
```

Any text editor works as well. On the machines where nothing is there yet, he creates the file at that path.